**We have five legacy Claude models in one config file. Does one computer use flag cover them all?**

*I maintain a model router and hoped to set a single value for desktop control.*

You need two values. Computer use is in beta on these older models, and each one requires its own beta header on every request:

| Beta header | Models |
| --- | --- |
| `computer-use-2025-11-24` | Claude Opus 4.7, Claude Opus 4.6, Claude Opus 4.5, Claude Sonnet 4.6 |
| `computer-use-2025-01-24` | Claude Haiku 4.5 |

The November 2025 header goes with the `computer_20251124` tool version, and the January 2025 header goes with `computer_20250124`. In the SDKs, pass the header through `betas` and use the beta namespace. Bash or text editor tools in the same request don't need it.